Which project instruction files a pull request review picks up depends on the files that changed. For every changed file, Claude Code's Code Review reads any `CLAUDE.md` found in that file's parent directories, and it also reads the `CLAUDE.md` at the root of the repository. Those locations accept an `AGENTS.md` too, whether or not a `CLAUDE.md` is present there.